**How many fields does a "show this to the user" tool need?**

*Designing one for a long Claude Fable 5 agent. I've sketched priority, type, title, body… overkill?*

A single required string is enough. This definition lets Claude Fable 5 display progress updates, partial results or verbatim content before the task finishes:

```json
{
  "name": "send_to_user",
  "description": "Display a message directly to the user. Use this for progress updates, partial results, or content the user must see exactly as written before the task finishes.",
  "input_schema": {
    "type": "object",
    "properties": {
      "message": {
        "type": "string",
        "description": "The content to display to the user."
      }
    },
    "required": ["message"]
  }
}
```

Your application renders `message` in its UI and returns a simple acknowledgement. Also add a system prompt instruction to use the tool, since Claude Fable 5 rarely calls it without one.